**How does Claude work out which tool call my output answers? I guessed I'd repeat the tool's name, like `get_weather`, next to the result.**

The link is the call's ID, not the tool's name. In the Claude Messages API, Claude requests a tool with a `tool_use` block that has an `id`. You reply with a `tool_result` block whose `tool_use_id` is that same value and whose `content` is the output. The `tool_result` block belongs in the content array of a message with the role `user`.

Suppose Claude sent this block:

```json
{"type": "tool_use", "id": "toolu_abc123", "name": "get_weather", "input": {"location": "Paris"}}
```

Your matching message is:

```json
{"role": "user", "content": [
  {"type": "tool_result", "tool_use_id": "toolu_abc123", "content": "72°F and sunny"}
]}
```

Copy the ID from the actual response you received, since `toolu_abc123` is only an example value.